**Incident review: 400 errors after switching the app to Claude Opus 5.6**

*Background.* A language-tutoring app for iOS calls the Claude API from the device with App Attest, using the beta Claude for Foundation Models Swift package. The organization has legacy zero data retention (Legacy ZDR).

*What happened.* The team tried Claude Opus 5.6 with a Developer API key, saw it work, and pointed a device build at the same model. The app's requests came back with a 400 error.

*First hypothesis, rejected.* An engineer suspected a model restriction. App Attest apps are barred from relaxed safeguards and from models that need special access, such as Claude Mythos models, even when the organization holds that access through the Cyber Verification Program or something similar, since anyone can install an app. Every model available to all customers is allowed, so the team looked at retention next.

*Cause.* Claude Opus 5.6, like Claude Fable 5.2, is a Covered Model, and Covered Models require 30-day data retention. In an organization with Legacy ZDR, App Attest requests to Covered Models return 400. A Developer API key that can call the same model under Legacy ZDR proves nothing about the app.

*Fix.* The team enabled 30-day retention for the app's workspace, which allows the requests. The setting is not limited to app traffic: Developer API key requests in that workspace fall under it too, and the owners of those keys were told first.

*Follow-up.* For each call to a Covered Model, Anthropic retains the request, with the earlier messages inside it, and the response. The team added this to its App Store privacy details and its privacy policy.